Omar, a site reliability engineer whose company reaches Claude through Google Cloud, keeps the quicker setting switched on and wonders whether it works with the newest Opus. That setting is fast mode, and Claude Code 2.1.354 added it for Opus 5.6 on Google Cloud's Agent Platform (Vertex) and on Claude Models on Google Cloud (Anthropic managed).

A friend of Omar's at another company also has fast mode on, yet her new sessions still open on Opus 5.5. The same release accounts for that: new sessions with fast mode on, in the terminal and VS Code, stay on Opus 5.5 wherever Opus 5.6 can't run fast. To switch, she picks Opus 5.6 in the model menu.